**If I take a partner's driver for Claude's SDK toolsets, what are my choices, and is the safety setup done for me?**

Four partners publish drivers for the toolsets, which are in beta in the Python and TypeScript SDKs. Browser Use has one for the browser toolset, Browserbase has a Stagehand driver for the browser toolset, Daytona covers the computer toolset, and E2B covers both the browser and computer toolsets.

The precautions still apply to a partner's driver. Before it runs against anything but a throwaway browser, write a URL policy, since the SDK checks no URL without one. Also use a browser profile that isn't signed in to accounts whose data or actions you wouldn't hand to Claude.